**A log of every state change in the email agent demo**

Data behind a task board or a financial dashboard can be written by more than one part of the email agent demo in `anthropics/claude-agent-sdk-demos`, since both actions and listeners update it. Under the demo's proposed architecture, every change to this stored data, known as UI state, is logged. The UI State and Components Specification counts that logging as a benefit of the design and gives it the name auditability.